**`logToSalesforce(caseId, sessionData)`**

`logToSalesforce` is an example function in the customer support co-browsing guide of the partner-built Zoom plugin, found in the GitHub repository anthropics/knowledge-work-plugins. It records a Zoom Cobrowse session, in which a support agent views a customer's browser in real time, on a Salesforce case. The function calls `salesforce.cases.update` with the case ID and sets four custom fields: the session date, the PIN, the agent's ID and the duration.

```javascript
// Log cobrowse session to Salesforce case
async function logToSalesforce(caseId, sessionData) {
  await salesforce.cases.update(caseId, {
    Cobrowse_Session_Date__c: new Date(),
    Cobrowse_PIN__c: sessionData.pin,
    Agent_Id__c: sessionData.agentId,
    Session_Duration__c: sessionData.duration
  });
}
```